A software engineer at a publishing house has built an assistant on Domino that calls a language model several times per request. Some answers come out odd, and she wants to trace what the application does, but she has not yet added any tracing code.

The Domino Data Lab plugin for Claude has a command that adds it:

```
/domino-trace-setup
```

This command sets up GenAI (generative AI) tracing for an agent or LLM application, a category that includes her assistant. It makes three additions: Domino SDK imports, `@add_tracing` decorators, and `DominoRun` context. For traditional ML, the plugin offers `/domino-experiment-setup` instead, which sets up MLflow experiment tracking. She gets both commands by adding the plugin from claude.com/marketplace/plugins/dominodatalab.